**What lifetimes can a Claude Developer API key have, and can I set one later once I know how long the project runs?**

Decide up front. You choose the expiration when you create the key on the API keys page of the Claude Console (`platform.claude.com/keys/api-keys`), and it can't be changed afterward. Your options are:

- A preset of 3 hours, 1 day, 7 days, or 30 days
- A custom date and time
- **Never**, intended for keys that you keep in a secrets manager and rotate yourself

An organization can narrow that list. If yours has a maximum expiration policy, the Console limits presets and custom dates to that maximum, and **Never** isn't offered.